**Does the project filter follow child sessions?**

*A thread in our project kicked off another session for a teammate. I expected it under the same project.*

It doesn't follow them. In the Claude Enterprise Compliance API, `project_ids[]` on `GET /v1/compliance/apps/sessions/remote` lists the sessions of projects in the new projects experience, but it leaves out sessions that one of the project's own sessions starts for a user. The exception is threads on a user's machine.

Comparing your results with the project's `chats_count` won't expose the omission, because that count excludes the same sessions. The filter and the count can look consistent while such sessions exist.